A federation profile, not the federation environment variables, is what the Anthropic Terraform provider needs on GitHub Actions. The profile saves the access token it obtains, and `terraform apply` depends on that. The command connects twice, first to plan and then to apply. By default the Claude API accepts a GitHub Actions identity token a single time, so the second connection has to reuse the saved access token. With only the environment variables, `terraform apply` fails.